**Q: Self-hosted environment, Claude Managed Agents (beta). Session is stuck `idle` with `requires_action`, no error event anywhere, and my worker logs show a memory-store mount error. How do I unstick it?**

Send a `user.interrupt`. When a self-hosted worker fails the work item that it claimed, a memory-store mount error being one example, the session looks just as you describe: `idle`, `stop_reason: requires_action`, and no error event. The interrupt re-queues the work for the next worker claim.

```ts
await client.beta.sessions.events.send(sessionId, {
  events: [{ type: 'user.interrupt' }],
});
```

That TypeScript call matters here only because of this special case. Against a session that is already `idle`, an interrupt is normally a no-op.